**Where to send a problem with Claude's browser extension**

The right channel depends on the kind of problem. An account difficulty or a technical fault goes to Support. Unexpected behavior from Claude in the browser can be reported as suspected prompt injection. A reaction to a particular response, good or bad, is given with the thumbs up or thumbs down in the side panel. Those are the ways to report issues with Claude in Chrome.